**Hive plugin for Claude: which tools touch accounts and projects?**

The Hive plugin's page in the Claude marketplace lists its tools by name. The plugin connects Claude to a Hive workspace, and these are among the listed tools.

Two are account tools: `accountActivityFeed` and `accountManagementStatus`.

Three carry "project" in their names: `addProjectBudget`, `addProjectOwner` and `addStatusToProjectView`.

Several general tools appear as well: `addActionActualTime`, `addDashboardTab`, `addFilesToFileLibrary`, `activateSequenceVersion` and `aggregateRecords`.

These ten are only part of what the page shows. The same list also includes finance-related tools, campaign column tools, and tools for comments and reactions.